**Q: I'm poking around Anthropic's healthcare repo. Is there a protocol template in there, and where does it cover the drug or device being tested?**

Yes. The clinical-trial-protocol skill, in the healthcare plugin of the GitHub repository anthropics/healthcare, includes an asset named `FDA-Clinical-Protocol-Template.md`. It is a suggested protocol format for Phase 2 and 3 trials funded by the National Institutes of Health (NIH) and conducted under an FDA Investigational New Drug (IND) or Investigational Device Exemption (IDE) application.

The product under test is covered in Section 6, Study Intervention. Within it, subsection 6.1.1 is Study Intervention Description, subsection 6.1.2 is Dosing and Administration, and subsection 6.2.1 is Acquisition and accountability.